What should an insurance chatbot do with a question about neither cars nor insurance? In the ideal interaction from Anthropic's customer support agent guide, Claude makes clear that unrelated topics are something it does not discuss, and it brings the customer back to car insurance. The guide groups this redirection, together with staying on the car insurance topic in general, under the task called conversation management.